Preparing an internal workshop, Aisha wants colleagues to watch an agent's context swell and then shrink through two different cleanups in a single run.

The Claude Cookbook's combined demo (March 20, 2026) shows how to place thresholds for that with the Claude API's beta context edits. Its research agent reads files in two batches. The trigger for tool-result clearing (`clear_tool_uses_20250919`, which drops old tool output) is 200,000 input tokens. The trigger for compaction (`compact_20260112`, which summarizes the conversation) is 180,000. Both sit above the first batch's ~167K tokens, so neither fires early and the rise stays visible.

When the second batch pushes context to ~330K tokens, clearing fires first and drops the earliest file reads. Compaction then fires on what clearing left. The run passes `betas=["context-management-2025-06-27", "compact-2026-01-12"]`. Aisha should tell attendees that this tuning is for demonstration, and that a production configuration depends on the agent's context-growth pattern.